Halfway through the fall term, a student in an immigration clinic withdraws from school for family reasons. He wants to leave his two clients in good hands and wonders whether he must wait for the professor's end-of-term process to do it.

He does not have to wait. The `/semester-handoff` skill in Anthropic's legal-clinic plugin, part of the anthropics/claude-for-legal repository, names two audiences: the professor and departing students. The professor runs it to orchestrate offboarding for the full cohort. An individual student can run it on his own cases when he is transitioning mid-semester, with graduation and withdrawal given as the examples. The result is a handoff memo per case, which is then routed according to the supervision model the clinic has configured.